Prompt cache duration on the Claude API is a decision for the beginning of a conversation. Anthropic tested a late switch by adding a turn at the 1-hour duration to a conversation already cached at 5 minutes. That first 1-hour turn wrote the whole prompt again, one time. With 100,000 tokens on Claude Opus 5.5, it cost $0.80 USD, whereas a turn that read the cache cost $0.02 USD of input.